To make a backup model ignore the request's `speed` or `thinking` and use its own default, you need a way to unset the value for that attempt only. The same mechanism can fire by accident: some client libraries write out every unset field, which wipes these settings across all entries, whereas the SDK omits unset fields. The mechanism is `null` on a `fallbacks` entry in the Claude API's `server-side-fallback-2026-07-01` beta. It doesn't work this way for `max_tokens`, where `null` is treated as though the field weren't set.